Sasha's shell greets her with a colorful banner, and her checkout tool prints progress lines. She worries that all this text will confuse Claude Code when her script reports where the new isolated copy lives.

Her script is a WorktreeCreate command hook (`type: "command"`), which Claude Code runs to create a worktree. It returns the directory by printing the path as the last non-empty line of stdout. Claude Code removes ANSI escape codes before reading that line, and startup banners that appear ahead of the final `echo` are ignored.

Everything else the hook prints should go to stderr, so that it can't interfere with the path:

```bash
svn checkout https://svn.example.com/repo/trunk "$DIR" >&2 && echo "$DIR"
```

Here `>&2` diverts the checkout's progress output, and `echo "$DIR"` supplies the line Claude Code reads.